# Troubleshooting `claude_artifact_folder_moved` records

These entries cover the artifact folder move activity in the Claude Compliance API feed, `GET /v1/compliance/activities`. A containing folder is one that holds the moved folder, directly or through other folders.

**People gained access, but `member_gained_count` is 0.** The count covers only people with whom a containing folder was individually shared after the move and none was before. `member_lost_count` is the reverse. Groups and organization-wide sharing are outside both counts.

**Someone counted as lost can still open the folder.** Counted people can have access another way, such as the moved folder's own sharing.

**`member_lowered_count` is 0 although one folder gives a person less.** This count and `member_raised_count` cover people individually shared on a containing folder both before and after the move. Each person's level is the highest that any of those folders gave. The moved folder's own sharing is not compared.

**`organization_sharing_change` says `gained`, but members cannot open the folder.** The field follows saved sharing, which can differ from actual access, for example while sharing with the whole organization is turned off. It compares the highest level any containing folder gave the organization: `gained` (none, then some), `lost` (some, then none), `raised`, `lowered`, or `unchanged` (same, or none gave any). `unspecified` is also listed. The moved folder's own sharing is ignored.

**A count or the organization field is missing.** It could not be determined. Do not read it as zero or `unchanged`.

**A parent ID is missing.** No `parent_claude_artifact_folder_id` means the folder ended up in no other folder. No `previous_parent_claude_artifact_folder_id` means it started in none, or that the earlier parent could not be determined.

**It is unclear whether the owner made the move.** `moved_by_owner` is true for the owner and false for someone else.